Sending a create request again can look like ignoring the server when the failed response advised against a retry. For Create a plugin in Claude Platform's Plugins API there is no conflict, because the resend is how you find out whether the first attempt was stored. Listing versions after a failed Create a version call is equally unaffected. The header in question, `x-should-retry: false`, warns only against an unchecked repeat.